Transcripts and memory held by Claude Code, Claude Code on the web, Claude Tag or any other product outside chat and Cowork aren't removed when an Enterprise organization's retention period ends. The same is true of Cowork history that lives on a member's own computer. All of this data lies outside the custom data retention setting, including for organizations that use the new unified Claude experience.